**Q: Our team is starting to work with Azure Cosmos DB, and a colleague mentioned there's a Claude plugin for it. I assumed it only helps write queries. Is that right?**

That's too narrow. The plugin is called Azure Cosmos DB Assistant, and it appears in the Claude plugin marketplace on claude.com. Query optimization is one of four areas its listing names. The others are data modeling, performance tuning, and best practices. The listing sums up the plugin this way: "Expert assistant for Azure Cosmos DB — data modeling, query optimization, performance tuning, and best practices." Going by that description, the plugin's scope includes how you model your data and how you tune performance, in addition to improving the queries you run against Azure Cosmos DB.